Reading what an app's testing turned up is supported by five tools in one Claude marketplace connector. Defects are covered by `list_defects`, results by `get_test_result`, and sessions by `list_test_sessions` and `get_test_session`, while `get_qa_baseline` relates to the QA baseline that explores an app and writes its test cases. The connector is Qlane, which tests apps in a real browser.